Two founders of a fitness coaching startup disagree about their app. One wants a Zoom meeting to appear inside it. The other wants a video class screen of their own design. They ask which part of their Claude tooling handles each idea.

The partner-built Zoom plugin for Claude, found in the anthropics/knowledge-work-plugins repository, treats the two ideas as different destinations. Under its reference "Interview Answer: Routing with zoom-general", the triage skill `zoom-general` sends embedded meetings to `zoom-meeting-sdk` and custom video experiences to `zoom-video-sdk`. The first founder's plan, a meeting placed inside the app, is an embedded meeting and goes to `zoom-meeting-sdk`. The second founder's self-designed screen is a custom video experience and goes to `zoom-video-sdk`. Because the reference calls for the minimum set of specialized skills, the founders' choice decides which of the two is used.